A freight-tracking tool has Claude look up shipments on carrier sites. The developer wants to return parsed shipment details as a content block of his own design, placed next to the usual reply to a browser action.

The browser use tool (`browser_toolset_20260801` on the Claude API) doesn't allow that. A `tool_result` answering one of its member tools, such as `left_click` or `read_page`, may contain only three content block types:

- `text`, for an acknowledgment or the member's output,
- `image`, for a screenshot or zoomed capture,
- `browser_state`, for reported details such as tab titles, tab URLs, and downloads.

Shipment details read from the page belong in a `text` block, and a picture of the tracking page fits an `image` block. Tab-management results (`new_tab`, `list_tabs`, `switch_tab`, `close_tab`) are narrower still: exactly one `browser_state` block.